**Q: Some of our developers want the one-hour prompt cache in Claude Code. Does our gateway need to pass anything special through?**

It does if they connect in the Anthropic Messages format, by setting `ANTHROPIC_BASE_URL` to your gateway. When a developer opts in to the one-hour prompt cache TTL (time to live) there, Claude Code requests it in two places: the `ttl` field in `cache_control`, and an `extended-cache-ttl` value in the `anthropic-beta` header. Your gateway must forward that beta value. In the Amazon Bedrock or Google Cloud's Agent Platform format, Claude Code uses the `ttl` field alone, with no beta value. The same is true when the developer signs in to a Claude apps gateway, Anthropic's self-hosted gateway.